**Won't Claude Code fix a broken `~/.claude.json` on the next run?**

*My TypeScript Agent SDK app got `config_file_invalid`. I expected a retry to reset the file, but it fails the same way every time.*

Claude Code doesn't repair the file for you. `config_file_invalid` means `~/.claude.json` isn't valid JSON, and Claude Code leaves the file unchanged. A retry therefore fails in the same way until someone repairs it. Have your application stop retrying on this value and ask the user to fix the file.

The value arrives in `startup_failure_reason`, the field on the `error_during_execution` result that says why Claude Code refused to start, with the failure message in the `errors` array. `config_file_invalid` requires TypeScript Agent SDK v0.3.318 or later and Claude Code v2.1.318 or later.